**Q: I've been writing integrations for years and I've done the usual checks on this Claude API connection error: firewall rules reviewed, network settings allow the traffic, VPN is off. Still failing. How do I reach Anthropic?**

Go to the Claude Help Center and click the message icon in the bottom right. That puts you in contact with Anthropic's Support team for further assistance with the connection error. You've already covered the standard steps, which are checking for firewall rules or network restrictions that block the Claude API endpoint, allowing the connection in your settings, and running the request without a VPN, so asking for help is a sensible next move. There is a second route as well: in your Claude Console account, click your initials in the lower left corner, then choose "Get help."